JuzPost - Social Media Scheduler is a plugin listed in the Claude marketplace on claude.com. It lets a person schedule and publish social media posts from Claude. The listing names eleven destinations for those posts: YouTube, Instagram, Facebook, TikTok, X, LinkedIn, Pinterest, Bluesky, Threads, Tumblr and WordPress. An "Add to Claude" link appears on the plugin's marketplace page.